The ShipBob connector for Claude has three tools that fall outside its larger inventory, order and product groups. They are `channels-get-channel`, `ask-analytics` and `billing-get-invoices`. Among them, `ask-analytics` is the only tool in the connector's list whose name does not contain "get". The connector is built and maintained by ShipBob and appears in the Claude marketplace.